**`installedUpdateEnforcementHours`**

`installedUpdateEnforcementHours` sets how long Claude Desktop waits, after it finds a newer version installed on the device, before restarting itself. It applies to third-party (3P) deployments where `disableAutoUpdates` stops automatic updates and `installedUpdateEnforcementEnabled` is `true`, which turns the restart on. With a number from 1 to 72, the app restarts when those hours end, even while someone is using the computer. With the key unset, the app waits 72 hours and then until the computer has been idle for 10 minutes. In both cases the restart can still wait while Claude is working on a task.